`path` is an optional field of `download_completed`, the `state_changes` entry with which an application reports a finished download to the Claude API's browser use tool (`browser_toolset_20260801`). It gives the saved file's location. Include it only when another tool in the same environment, for example the bash tool or the `file_upload` member, can read the file there. If you leave it out, `download_id` is the download's only identifier, as in this entry:

```json
{
  "type": "download_completed",
  "download_id": "dl-2",
  "url": "https://example.com/pricing/price-list.csv"
}
```